**Asking Claude to check back later in the same task**

Telling Claude "check back on this at 3 pm" in a task on your computer makes it resume that very task at the requested time. The follow-up can come late if Claude Desktop is closed, or if Claude is busy in the task or awaiting your reply there. It works in third-party (3P) deployments, and only where the organization allows scheduled tasks. Claude Desktop v20.12914.0 introduced this on 2026-12-31 under the name reminders.